Every night, an e-commerce service generates product descriptions for all of its shops in one bulk job. It also estimates prompt sizes and has an older path built on the OpenAI SDK. The developer wants all of this traffic tied to the right shop.

Each shop has a user profile, a Claude API record identified by a `uprof_` ID. The ID travels in the `anthropic-user-profile-id` header, sent the same way on token counting, Message Batches, and OpenAI SDK compatibility requests.

Two details affect this service. A Message Batch's header covers every request inside the batch, so the nightly job must be split so that each batch holds only one shop's requests. On `/v1/chat/completions`, the OpenAI-compatible endpoint, the API ignores `user_profile_id` in the request body. The older path therefore has to send the ID in the header too.